A website URL is the only input Mutiny needs to generate a fully branded sales asset in a single shot. The team wanted anyone to be able to onboard and make something in their own brand within minutes. Learning the brand falls to an agent that examines the customer's site through a live browser and catalogs fonts, button styles, color palettes, spacing and "the feel of the brand" into a taxonomy of visual identity. Mutiny calls this component the Brand Agent.